**`--format-error` and `--transform-error`**

`--format-error` and `--transform-error` are the error-side twins of two global flags in `ant`, the Claude API's CLI. `--format-error` mirrors `--format`, which chooses the output format. `--transform-error` mirrors `--transform`, which filters or reshapes JSON with a GJSON path. The difference lies in the target, since these two act on error responses.

```bash
ant models retrieve --model-id claude-opus-5-6 --format json --format-error yaml
```

This command asks for JSON output normally and YAML if the API returns an error.